**Do you still need the host? Deciding after a refused allow in Claude Tag**

Whether the host is needed decides the fix when the Claude Tag API, a beta limited to Claude Enterprise organizations, won't allow it in a Bundle's domain entry (an item that allows or blocks hosts). An unneeded host can simply be left out of the request. A needed host requires editing the entry that blocks it, and that edit happens in claude.ai because the API can't change that entry. When claude.ai shows no such entry, your Anthropic account team is the contact. These steps resolve the `400` error with code `credential_host_restricted` on a domain entry.